**Windows here. My migrated project lists a folder, but Claude never sees its files and there's no error. What's going on?**

On Windows, a project migrated from a cloud provider to Claude Enterprise in Claude Desktop can list a folder that sits inside the Claude app's own data folder. Claude leaves that kind of folder out of every session in the project and shows no message about it.

To check, open the project and hover over each folder name under **Context** to see its path. If a path contains `cowork-user-files\Projects`, fix it in this order:

1. Add the folder you want to use under **Context**.
2. Move any files from the incorrect folder into the new one.
3. Remove the incorrect folder from the project.